The `/draft-response` skill in Anthropic's customer-support plugin gives a five-point approach to delivering bad news, with a feature sunset, a delay and a can't-fix as its examples. The first point reads "Be direct — don't bury the news". The draft then explains the reasoning honestly, acknowledges the impact on that customer specifically, offers alternatives or mitigation, and provides a clear path forward.